The `version` field in a Claude Code plugin's `plugin.json` controls releases when the plugin is published through the author's own marketplace, a `.claude-plugin/marketplace.json` catalog. If the field is set, a release consists of incrementing it and pushing. Users get the new copy in one of two ways: auto-update is on for that marketplace, which it is not by default, or they request it from their shell.

```bash
claude plugin update deploy-helper@your-marketplace
```

A listing in Anthropic's directory has its own update procedure.